`user.custom_tool_result` is the event that completes the host-side secret pattern in Claude Managed Agents. The pattern starts with a custom tool declared on the agent. When the agent emits an allowed `agent.custom_tool_use`, your orchestrator, which is the process reading the session's server-sent events (SSE) stream, performs the authenticated call using its own credentials and sends the outcome back in this event. The API key, token or service-account credential is never seen by the container.